Registration for a youth football league opens on a fixed morning, and parents are meant to log in with Claude accounts. The developer is still writing code and has left everything about the league's web address for the final evening.

That schedule is too tight. Publishing an OAuth app for Sign in with Claude (in beta) can ask for a DNS record that proves control of the app's domain, and a DNS change can take up to 48 hours to take effect. The work doesn't have to wait for submission. On the app's page in the Claude Console, the checklist includes a **Prove your domain** step, which lets the developer set the homepage and get the record early. Adding the record days ahead lets that wait pass while the sign-in code is still being finished.